A multi-tool test for a Claude API application is a request that requires more than one of the available tools. The reminder example in the Claude Academy course "Building with the Claude API" uses this prompt: "Set a reminder for my doctors appointment. Its 177 days after Jan 1st, 2050." It forces two steps. Claude first calculates the date with `add_duration_to_datetime`, the tool for adding a duration to a date, and afterward sets the reminder with `set_reminder`.